A product designer at a banking app wants to know what people said in last month's interviews, and he also needs to find participants for a follow-up study. He wonders whether he can simply ask for these things in ordinary sentences.

With Rally's MCP server, listed in the Claude marketplace as the rally-mcp plugin, he can. The plugin's listing names four capabilities. A user can search their participant pool using natural language. They can manage studies and interview sessions. They can access recorded transcripts and survey responses, which covers the designer's question about past interviews. They can also draft new studies through conversation, so the follow-up study can start as a chat with his assistant. His assistant sees only what his Rally account is authorized to view.